# The two shapes of `SDKResultMessage` in the TypeScript Agent SDK

The final result message in the TypeScript Agent SDK (`@anthropic-ai/claude-agent-sdk`) has the type `SDKResultMessage` and is marked `type: "result"`. The type is a union of two object shapes, called arms, and the `subtype` field tells them apart. The success arm has `subtype: "success"`. The error arm has one of four subtypes: `"error_max_turns"`, `"error_during_execution"`, `"error_max_budget_usd"` or `"error_max_structured_output_retries"`.

Eleven fields besides `type` and `subtype` are required on both arms, so code can read them before it checks the subtype: `uuid`, `session_id`, `duration_ms`, `duration_api_ms`, `is_error`, `num_turns`, `stop_reason` (a string or `null`), `total_cost_usd`, `usage`, `modelUsage` (an object keyed by model name) and `permission_denials`. Some optional fields are shared too. One is `resume_reason`, which explains why a turn continues an earlier one that a restart interrupted, and it can appear on a success result or an error result.

Other fields belong to one arm only:

| Arm | Required | Optional |
|---|---|---|
| Success | `result` (string) | `structured_output`, `deferred_tool_use` (`{ id, name, input }`) |
| Error | `errors` (array of strings) | `startup_failure_reason` |

The word "success" in the subtype is not a verdict on the turn. A result on the success arm has `is_error: true` when the turn ended in an error such as a failed API request. A complete check therefore reads `subtype` to learn which fields exist and `is_error` to learn whether the turn failed.

```typescript
import { query } from "@anthropic-ai/claude-agent-sdk";

for await (const message of query({ prompt: "Hello", options: {} })) {
  if (message.type !== "result") continue;
  if (message.subtype === "success") {
    console.log(message.is_error ? "failed:" : "done:", message.result);
  } else {
    console.log(message.subtype, message.errors);
  }
}
```